**commerce-trust-safety: poisoned content belongs in eval fixtures**

The commerce-trust-safety skill, part of the commerce-builder Claude Code plugin in anthropics/commerce-agents, gives two rules for adversarial evals of shopping and merchant agents. The first says where poisoned content is stored: "Poisoned listings, reviews, and messages live in eval fixtures merged in for a run, outside demo and catalog data." The hostile test content therefore has its own fixtures, and it joins the other data when an eval run merges it in.